`order=asc`, or no `order` parameter at all, is the recovery path when a newest-first (`order=desc`) read of a local session transcript in the Claude Compliance API fails with the 400 code `transcript_page_read_limit_exceeded` (page too large to read). Begin a fresh walk, meaning one pass through the pages, with no `page` value:

```text
GET /v1/compliance/apps/sessions/local/{session_id}/messages?order=asc
```

Give the client a request timeout of at least 5 minutes for this walk, and pass along each `next_page` value until it comes back `null`. A smaller `limit` is not a reliable way around the error.